# Sessions in Claude Managed Agents

Claude Managed Agents runs work inside sessions. A session is an instance of an agent placed within an environment. The agent and the environment are separate resources, each created on its own, and the session refers to both. The session also keeps the conversation history, which carries across multiple interactions.

## Creating a session

Two identifiers are required: an agent ID and an environment ID. With the Python SDK, where `client` is the SDK client and `agent` and `environment` already exist:

```python
session = client.beta.sessions.create(
    agent=agent.id,
    environment_id=environment.id,
)
```

Agents are versioned resources. Because this call passes the agent ID as a plain string, the session uses the latest version of that agent.

## The lifecycle

The call above is the first of two steps. The second is sending a user event to the session, which starts the work. A developer who already knows the first event can merge the steps by supplying `initial_events` at creation. Java and PHP spell the field `initialEvents`, while C# and Go spell it `InitialEvents`.

## State and retention

Sessions are stateful, and a session's transcript persists until you delete it. Claude Managed Agents is not eligible for Zero Data Retention (ZDR). The one exception is self-hosted Managed Agents under Legacy ZDR.

## Availability

The feature is in beta under the header `managed-agents-2026-04-01`. That beta status holds on the Claude API, Amazon Bedrock, Claude Platform on AWS, and Claude Models on Google Cloud (Anthropic managed). On Amazon Bedrock, most standard session code samples need changes and some parts of the general session guidance don't apply, so Bedrock developers should read the Bedrock-specific guidance for Claude Managed Agents first.